The Microsoft 365 connector is switched on in a Claude conversation from the message box. After connecting your Microsoft account once, select **+** at the lower left of the message box, look for **Microsoft 365** under **Connectors** or **Plugins**, and turn it on. From there, ask a question that depends on Microsoft 365 data, or request an action such as sending an email or updating a file. Claude works out which tools the request needs and uses them. Requests that change something also need write actions. The connector is available on the Free, Pro, Max, Ultra, Team, and Enterprise plans.